**Q: On my Mac, Claude Code searches files through Bash and I never see the Grep or Glob tools anymore. My colleague on Windows still sees them. Is my install broken?**

The difference is intentional. In Claude Code 2.1.117 (April 22, 2026), native builds on macOS and Linux replaced the `Glob` and `Grep` tools with two embedded programs, `bfs` and `ugrep`, available through the Bash tool. The change gave faster searches because it avoided a separate tool round-trip.

Two kinds of installation were left unchanged by that release: Windows builds and npm-installed builds. That explains what your colleague sees, and an npm-installed copy on macOS or Linux was also outside the change.